**How many connections can exist at once?**

One per side is the answer for any single app in the linked billing beta of Claude Platform OAuth. An organization tied to user profile A can't simultaneously be tied to profile B of the same app, and profile A can't simultaneously be tied to a second Claude organization. The record that makes such a tie is called a connection. An attempt to exceed either limit creates nothing and fails with `user_profile_already_linked`.